**Designing Claude training for employees**

*I'm new to L&D and planning Claude training. Would a recorded demo do the job?*

Make it hands-on-keyboard when possible, because the value of Claude shows up in doing rather than watching. When designing the program, reference Anthropic's research-backed AI Fluency principles.

Plan for a progression as well. Users begin by completing a single task with a connector, which gives Claude access to a tool they use. This is the Activation phase, whose aim is to get every user from zero to that first successful task. Next they build competence with skills (task instructions for Claude) and plugins (packages of skills and connectors). Eventually they reach the point where Claude runs workflows for them automatically.